Any support ticket that could have been a knowledge base article counts as a content gap, which is why missing topics should be tracked. Published articles are judged on impact, and those that don't get traffic or don't reduce tickets should be either improved or retired. These two practices come from the writing guidance in /kb-article, a skill in the customer-support plugin of Anthropic's knowledge-work-plugins repository.